**Leaving Claude Tag setup partway through**

Stepping away during Claude Tag setup keeps the Slack pairing but loses whatever was selected on the Launch step. Only a few tasks happen away from the setup page: adding the app in Slack, sending the connect message there, and installing the Claude GitHub App for teams that connect GitHub. The rest is done on one page at claude.ai/admin-settings, under Organization settings › Products › Claude Tag.